Mistyping the environment ID in a setup request for a new Slack channel produces a `404` from the Claude Tag API, which is a beta open only to Claude Enterprise organizations. The message reads `settings.environment_id: names no environment the organization can use`. Setup of the channel itself went through, but none of the settings were stored. With a valid environment in hand, resend the setup request or update the channel's settings. In `error.details.error_code`, this case is `slack_channel_set_up_environment_not_found`.